**Which classic Zoom scope lets my app create, edit and delete meetings?**

Use `meeting:write` or `meeting:write:admin`. In the classic OAuth scopes reference of the Zoom plugin for Claude (part of `anthropics/knowledge-work-plugins` and based on Zoom's developer docs), `meeting:write` is described as "View and manage your meetings" and `meeting:write:admin` as "View and manage all user meetings". Both permissions list the same 25 associated APIs. Among them are Create a meeting, Update a meeting, Delete a meeting and Update meeting status, along with Create a meeting's invite links and Create a meeting template from an existing meeting. Because the API lists match, the choice between the two comes down to the descriptions: your meetings or all user meetings.